First a tool result, then new text, then a new `stop_reason`: that is the layout of the Claude API response that follows a developer's `tool_result` message in a turn mixing server and client tools, provided Claude called the server tool directly. The opening block, for instance `web_fetch_tool_result`, answers a `server_tool_use` `id` from the previous response. It appears now because the API joined the client results to the unfinished assistant turn and only then ran the deferred server tool.